`DISABLE_TELEMETRY` is set on Claude Code sessions that the VS Code extension starts while VS Code's telemetry setting is off, a change made in Claude Code 2.1.311. Sessions started under that condition send no usage metrics, send no error reports and fetch no feature flags.